**My project isn't stuck at all right now. I figured the problem inversion part of the Bio-Research problem-selection workflow is something you only do once you hit a wall?**

The workflow schedules it before that point. The Problem Inversion Toolkit is Phase 8 of the Skill 9 Meta-Framework in the Bio-Research plugin's scientific-problem-selection skill. It uses Skill 7 and takes about 1 day. The phase is explicitly preparatory: you may not need it now, but you will have a framework ready when a crisis hits. You review three inversion strategies, pre-plan how they would apply to your likely obstacles, and create a Problem Inversion Analysis of 1-2 pages along with a quick-reference guide for crisis.